Who can use an organization-owned plugin in Claude Enterprise is governed by installation settings, and setting or removing one leaves a record on the Compliance API Activity Feed. A script that joins these records to Plugins API data should match on the pair of `name` and `marketplace_id`, since the record does not identify the plugin by its `id`. The event to filter for is `plugin_installation_preference_updated`.